**Putting the verification inside the agent that answers**

A team wants fewer mistakes from a Claude Managed Agents (beta) tutor that solves one problem per request, and their first idea is a second agent that grades the first. The recommended path improves the single agent instead. First, it is given the reference documents and the tools that the problems call for. Second, it is told to review its work before sending a reply, and the place for that instruction is the agent's `system` prompt.